Reviewer time for an automated diligence table scales with `unclear` + `needs_review` + `answered` cells together, not just with the cells that were flagged. That estimate comes from the README of `diligence-grid`, the data-room review template in anthropics/claude-for-legal. The reasoning is that an extractor can misread a clause and still produce an "answered" cell, and a deal-killing contract can be labelled immaterial, because the template's materiality filter and column classifications rest on heuristics instead of legal judgment.